An engineering manager named Dana has her work tools connected in Claude.ai and is about to type "tell me how the project is going." Her inbox and Slack workspace cover a dozen projects, and that sentence names neither a place to search nor anything to track.

The key to a good status-tracker prompt for Claude is being specific about what to track and where to look. For a project called Hermes, Dana can name each location and narrow it:

```
I need to consolidate project status from multiple sources into a task tracker.

Pull information from:
- Gmail (past 2 weeks, search "Project Hermes")
- Slack #hermes-sprint channel
- Google Drive "Project Hermes" folder
- Recent calendar meetings
```

The prompt gives Gmail a time window and a search term, Slack a channel, and Drive a folder. Dana follows it with the details she wants for each task, such as owner, status and blockers.